A spreadsheet-analysis tool has a "How it got there" drawer beneath each answer. On Claude Opus 4.6 with thinking turned on, the drawer filled by itself. On `claude-opus-5-6` it opens blank.

The default differs between models. Claude Opus 4.6, 4.5 and 4.1 summarize their reasoning by default when thinking is on. Claude Opus 5.6 returns empty `thinking` blocks by default, and it provides reasoning summaries only when the `display` field of `thinking` is `"summarized"`. With the Python SDK:

```python
client.messages.create(
    model="claude-opus-5-6",
    max_tokens=16000,
    thinking={"type": "adaptive", "display": "summarized"},
    messages=[{"role": "user", "content": "..."}],
)
```

The drawer will also receive summaries of progress updates, meaning longer text written between tool calls, mixed in with the reasoning. The other value, `"updates"` (beta), wouldn't help here because it keeps reasoning hidden.